Broad, one-to-many campaigns had stopped producing enough growth, so a more targeted and personalized go-to-market model was needed, one that AI would have to operationalize and scale across marketing and sales. That was the assessment of Sarah Kim, who heads marketing for Cox Business at Cox Communications. It matched the ordering Cox's leadership had set for AI adoption, where revenue growth came ahead of customer experience and cost as the top priority and also proved the most difficult one. A Claude customer case study dated June 29, 2026 records her remarks.